SessionStart is a component of the PandaDoc plugin for Claude, shown in the plugin's Claude marketplace listing under "What's included". The listing describes it in one line: "Runs when a session starts". It appears separately from, and after, the plugin's seven listed skills, such as `pandadoc-contract-register` and `pandadoc-signing-velocity`. The plugin as a whole is for creating documents, sending them for e-signature and tracking who has signed.